An engineer at a campground reservation service lists agents through the API as a pre-check, then finds nothing about the call in the log of the self-hosted Claude Managed Agents server. She wonders whether silence means she can go ahead and enable workload authorization grants (WAG, in beta), which get each agent an OAuth token.

It doesn't. The check needs that call's `/v1/agents` `request` line in a server's `info`-level log, and there are three outcomes:

- **Line missing, or a status other than `200`:** fix the call or the log level, and try again.
- **Status `200` with no `workspace` field:** continue with the setup.
- **A `workspace` field is present:** stop, because the standard steps can open other hosts. See the rules for `config.mcp.allowed_hostnames` in the documentation in the release's archive.

Her case is the first one.